**The status line we deployed in Claude Desktop on 3P isn't showing above the message box. Where do I start looking?**

Start with `main.log`, which sits in the logs directory on the affected user's device, and search it for `sessionStatusLine`. That is the name of the configuration key that turns on the status line in Claude Desktop on third-party (3P), the one line of your organization's text that a program you install prints above the message box. Matching entries tell you whether the key was rejected, or whether the program wasn't run, exited with an error code, or timed out. The log entries leave out whatever your program printed. For the program's own error messages, run it yourself in a new terminal window with Claude Desktop's working directory and `PATH`.